To get documentation for one exact library, a user can write something like "use library /supabase/supabase for API and docs" in a prompt. To get documentation for a particular release, the user states the version in the prompt. Both techniques work with the Claude marketplace plugin Context7, which brings documentation from source repositories into an LLM's context.